**Quick one: when Claude's Usage and Cost Analytics API decides who made a request, who gets the credit, the person or the key?**

The identity behind the request gets it. The API, which is in beta, records that identity in a dimension called `actor`. An actor can be a user, a service account, or a federated cloud identity. A federated cloud identity is an AWS or Google Cloud principal, and it applies to organizations that access Claude through their cloud platform.

The API key is the fallback. It becomes the `actor` only when no user, service account, or federated identity stands behind the request. Usage that can't be attributed to any identity has `actor: null`.